Anthropic's synthesize-research skill, in the product-management plugin of the GitHub repository anthropics/knowledge-work-plugins, makes two claims about triangulation, the practice of combining multiple data sources in user research. A finding that several sources and methods support is much stronger than a finding that rests on a single source. Disagreement between sources is treated as interesting too, because it may reveal different user segments or different contexts.